**Express.js middleware for SharedArrayBuffer**

Express.js middleware is the Zoom plugin guide's way of enabling SharedArrayBuffer for the Zoom Meeting SDK Web on an Express server. SharedArrayBuffer is a web API for shared memory in JavaScript, and it depends on cross-origin isolation. The function passed to `app.use` calls `res.setHeader` twice, setting `Cross-Origin-Opener-Policy` to `same-origin` and `Cross-Origin-Embedder-Policy` to `require-corp`, and then calls `next()`.

```javascript
app.use((req, res, next) => {
  res.setHeader('Cross-Origin-Opener-Policy', 'same-origin');
  res.setHeader('Cross-Origin-Embedder-Policy', 'require-corp');
  next();
});
```